Creating primitives, applying modifications, and querying design data are examples of Autodesk Fusion operations that a user can run while staying in Claude. The Autodesk Fusion plugin in the Claude marketplace lists this under the name "Live command execution". It is provided by the Fusion MCP server, through which Claude sends tool requests to a live Fusion session.